**Line rebuilding: the first stage of parsing cited Claude extraction**

Line rebuilding turns the `text` blocks of a cited "field: value" answer from the Claude API back into lines. It reads blocks in order, appends text to the current line, opens a new line at each newline character, and attaches a block's `citations` to every line containing part of its text. This Python sketch works on `content`, the response's blocks as dictionaries:

```python
lines = [{"text": "", "citations": []}]
for block in content:
    if block["type"] != "text":
        continue
    for i, part in enumerate(block["text"].split("\n")):
        if i > 0:
            lines.append({"text": "", "citations": []})
        if part:
            lines[-1]["text"] += part
            lines[-1]["citations"].extend(block.get("citations") or [])
```